Two years of existing accounts sit in a role-play tutoring platform's database when the team adds a column for "restricted or banned by Anthropic". The plan is to leave it empty and let incoming notifications fill it.

Those notifications won't cover the past. With organization webhooks (beta on the Claude API, header `webhooks-2026-10-07`), no `user_profile.enforcement_action_opened` event is sent for an enforcement action that opened before you registered your endpoint, or before Anthropic turned on event delivery for your organization. Delivery of user profile events isn't live yet either.

The actions do appear on the user profiles, so backfill the column by listing profiles with both filters:

```
enforcement_status[]=restricted
enforcement_status[]=banned
```

Request pages until `next_page` is `null`. Leave `user-profiles-2026-09-04` and earlier user profiles betas out of the `anthropic-beta` header, since the filter returns a `400` with them.